**Q: What does the body of `POST /v1/messages/batches` look like, and how many requests fit in it?**

The body of the Create a Message Batch endpoint has a `requests` array, which must hold at least 1 item and at most 100,000. Each item is an individual request to create a Message, written as an object with two fields:

- `custom_id`: a string that you provide to identify the request.
- `params`: an object with the Messages API creation parameters for that one request, such as `model`, `max_tokens` and `messages`.

Because `params` sits inside each item, every request in the Message Batch carries its own parameters. An empty `requests` array is below the minimum, and a job of more than 100,000 requests does not fit in a single batch.